Kenji, a freelance developer, attached a client's repository to a Claude chat, found the bug with Claude's help, and then asked Claude to fix the file, run the tests, and open a pull request. Nothing in the repository changed.

He was using the GitHub integration in the Claude apps, which exists so Claude can read repository content and answer questions about it. It does not act on the repository. The product for making changes is Claude Code: when the goal is to have Claude edit code, run commands, and open pull requests in a repository, Claude Code is the one to use. Kenji can keep the GitHub integration for understanding a codebase, such as tracing how a function works, and switch to Claude Code for the fix itself.